**Q: So clean-data-xls never overwrites the original cells?**

It can, in two situations only. The clean-data-xls skill, part of the financial-analysis plugin in Anthropic's anthropics/financial-services repository, normally has Claude put a formula in a helper column beside the original data. Overwriting in place with computed values is allowed when the user explicitly asks for it, or when no sensible formula equivalent exists. The skill's example of the second case is encoding repair, such as fixing mojibake, which is garbled text like `Ã©`. Overwriting originals also counts as a destructive operation under the skill, so Claude is told to confirm with the user first.